**Q: How do I install the LSEG plugin, and do I need anything beforehand?**

Install the LSEG Financial Analytics Plugin, a partner-built plugin in Anthropic's anthropics/financial-services repository, with this command:

```
claude plugins add LSEG
```

The plugin has two requirements. The first is access to the LSEG MCP Server with valid credentials. The second is LSEG data entitlements for the relevant product offerings. The plugin's eight commands, such as `/macro-rates` and `/analyze-bond-rv`, work by orchestrating LSEG's financial analytics MCP (Model Context Protocol) tools.